Low is the bottom severity level in Claude Security, a beta capability for users on Enterprise plans. A Low finding has limited impact, and exploiting it needs a login or network proximity plus special conditions that are outside the attacker's control. The typical example is a timing side-channel requiring network proximity and thousands of requests.